**When the session budget check happens**

The session budget check in Claude Managed Agents (beta) runs before each model request and never in the middle of one. The platform looks at the list cost consumed so far, meaning usage priced at public list rates. Once that reaches the cap, every thread pauses ahead of its next request, while a request already in flight finishes. A paused session's `list_cost` therefore equals `max_list_cost` or slightly exceeds it: a cap of `"50"` (50 cents) can end with `"53"`. That outcome is expected and is not a billing error.